The platform team at Owen's company has a command-line tool that searches their repository's file index. Owen wants the smallest possible piece of glue so that typing `@` in Claude Code draws on that tool.

Claude Code's `fileSuggestion` setting runs a custom command for `@` file path autocomplete, passing it JSON on stdin with a `query` field. A short Bash script can extract the query with `jq` and hand it to the index:

```bash
#!/bin/bash
query=$(cat | jq -r '.query')
# Replace your-repo-file-index with your own file search command
your-repo-file-index --query "$query" | head -20
```

`your-repo-file-index` is a placeholder, so Owen substitutes his team's search command. The output has to be newline-separated file paths, of which Claude Code shows at most 15. He then points the setting at the script:

```json
{
  "fileSuggestion": {
    "type": "command",
    "command": "~/.claude/file-suggestion.sh"
  }
}
```